Listed agents, the ones named in `workflows.predefined_agents`, bring their own configuration into a dynamic workflow run in Claude Managed Agents (beta). A workflow run is a job that the session's agent writes and starts in order to spread work across threads. Inside it, a listed agent behaves as a roster agent does after the coordinator delegates a task to it: its thread takes the model, system prompt, tools, MCP servers and skills from that agent's own config. Agents defined by the workflow differ, since they run on the session agent's model.